Allowed network hosts is a list to which a Claude for Government agency adds hosts, such as package registries, that its tools use. For Claude Desktop, the agency network must also allow every host placed on that list. The same goes for the addresses of any connectors configured on the Config page, including Microsoft 365 if that connector is set up, and for the telemetry collector if the agency has set one.